An organization that wants to keep members off certain Claude models, or stop them from choosing the highest effort levels on a model, needs an Enterprise plan and someone with the right to make the change. That person is a Primary Owner, an Owner, or a member on a custom role that carries the Identity & Access permission. The restriction may cover everyone or only particular custom roles. It is configured under Organization settings > Models, and the feature is called model access settings.